`CLAUDE_CODE_ENABLE_GATEWAY_MODEL_DISCOVERY` is the environment variable that lets you select your LLM gateway's models from the `/model` picker in Claude Code. The gateway is the proxy your organization runs between Claude Code and the model provider. Set `CLAUDE_CODE_ENABLE_GATEWAY_MODEL_DISCOVERY=1` in your shell, or save the variable by adding it to the `env` block of `~/.claude/settings.json`:

```json
{
  "env": {
    "CLAUDE_CODE_ENABLE_GATEWAY_MODEL_DISCOVERY": "1"
  }
}
```